An inherited crossword-clue generator arrives with one sticky note: "Works fine, calls Claude, date in config is old." The new maintainer sees `2023-06-01` in the settings and wonders whether anything has come out since.

That date is the Claude API version, sent in the `anthropic-version` request header. Three versions exist: the initial release `2023-01-01`, then `2023-06-01`, and the newest, `2026-10-21`. The clue generator is one version behind.

Anthropic recommends using the latest API version whenever possible, so the target is `2026-10-21`. The steps are laid out in Anthropic's guide titled "Migrating to API version 2026-10-21", which shows how to upgrade. One exception would change the plan: on Amazon Bedrock, `2026-10-21` is available for Claude 4.7 and later models, and an app that uses an earlier Claude model there keeps the API version it uses today.